**If an employee messages Claude Tag privately in Slack, who pays? I assumed it all counts against our monthly spend limit.**

It depends on whether the sender has connected a Claude account.

When a member with a connected Claude account sends Claude a one-to-one DM, the work bills to that sender's own seat. The seat's usual limits cap it, and the organization's spend limit (the monthly cap on Claude Tag's use of the usage balance) does not.

When a member who hasn't connected a Claude account sends the one-to-one DM, the work bills to your organization's usage balance instead, and it's capped by the limits for each member.